**Timeline: Adverse Event Recording Across One Participant's Study**

This timeline follows the example text in section 8.3.4 of FDA-Clinical-Protocol-Template.md, the protocol template in the clinical-trial-protocol skill of Anthropic's anthropics/healthcare repository. The text is a guide to be customized for each trial. AE means adverse event and SAE means serious adverse event.

**Informed consent.** The recording window opens. A designated role or named person records all reportable events with start dates any time after consent is obtained.

**Screening.** Any medical condition present when the participant is screened is baseline and is not reported as an AE. Should the participant's condition deteriorate at any time during the study, it is recorded as an AE.

**Each study visit.** The investigator inquires about AEs and SAEs that have occurred since the last visit.

**When an event occurs.** An AE that does not meet SAE criteria, including a local or systemic reaction, goes on the appropriate case report form (CRF). The form holds the event description, time of onset, the clinician's assessment of severity, the relationship to study product, and the time of resolution or stabilization. Only people with the training and authority to make a diagnosis assess that relationship. Every on-study AE is documented regardless of relationship and followed to adequate resolution.

**As the event evolves.** Changes in severity are documented so the duration at each level can be assessed. For an intermittent AE, each episode's onset and duration are documented.

**7 days after the last day of participation.** The window closes for new non-serious AEs.

**30 days after the last day of participation.** The window closes for new SAEs. Events are followed for outcome information until they resolve or stabilize.